**Skip the tool, echo the raw text, let Claude try again**

Validation failure on eagerly streamed Claude API tool input can be reported back as long as the `tool_use` block is available. That is the case for raw SSE clients and for manual loops once `get_final_message()` (Python) or `finalMessage()` (TypeScript) has returned. The client leaves the tool unexecuted and replies with an error result containing the received text. Serializing with a JSON library, never by concatenation, escapes any quotes in it. The text sits under the key `INVALID_JSON`:

```json
{"type": "tool_result", "tool_use_id": "toolu_01...", "is_error": true, "content": "{\"INVALID_JSON\": \"<the unparseable input you received>\"}"}
```